**Compliance API and `anthropic-version`: two checks for the Safety Cases API**

The Compliance API has to be turned on for Safety Cases API requests to work, and the `anthropic-version` header has to be sent with each request. These are the two items to inspect when every call, without exception, returns a 400 error. Confirm both of them: look at whether the Compliance API is on, set it up if it isn't, and then examine the headers on your outgoing requests for `anthropic-version`.